A hematology researcher trained an integration model on blood cells, only some of which had known types. She now wants suggested types for the unannotated cells, a sense of how sure the model is, and coordinates for plotting.

A trained scANVI model, the semi-supervised model in the scvi-tools reference `scrna_integration.md` of Anthropic's bio-research plugin, supplies all three:

```python
adata.obsm["X_scANVI"] = scanvi_model.get_latent_representation()

predictions = scanvi_model.predict()
adata.obs["predicted_cell_type"] = predictions

soft_predictions = scanvi_model.predict(soft=True)

sc.pp.neighbors(adata, use_rep="X_scANVI")
sc.tl.umap(adata)
sc.pl.umap(adata, color=["batch", "cell_type", "predicted_cell_type"])
```

`get_latent_representation()` returns the integrated latent space, stored as `X_scANVI`. `predict()` gives predicted labels for unlabeled cells, saved here in `predicted_cell_type`. Adding `soft=True` returns prediction probabilities instead. The scanpy (`sc`) calls at the end draw a UMAP colored by batch, existing label and predicted label.